Each rival in a competitive landscape deck is described once in numbers and once in words. The written table gives the business in a single sentence, 2-3 bullets of strengths, 2-3 bullets of weaknesses and the company's current strategic priorities. The numeric table reports revenue, growth, gross margin, market cap, profitability, customers, retention and market share. Anthropic's competitive-analysis skill, published in anthropics/financial-services, prescribes this pair of tables as Step 6, the competitor deep-dives.